**Q: Our team never wrote a `CLAUDE.md`, but we have `AGENTS.md` files scattered around, one at the top and a few in subfolders. What does Claude Code do with those out of the box?**

Claude Code's built-in agents-md plugin picks them up. In its default mode, `claude-md-or-agents-md`, a project with no instruction files of its own gets its `AGENTS.md` files instead, loaded exactly where and how `CLAUDE.md` would be.

Every `AGENTS.md` and `.claude/AGENTS.md` on the path from the root down to the working directory joins the instruction files that the engine renders. Subfolders are handled as files are read: a `Read` under a subdirectory attaches that directory's `AGENTS.md`, unless a `CLAUDE.md` in that directory claims it.